**`conflict_error` (409) in the Claude API**

`conflict_error` goes with HTTP 409 and indicates that a request conflicts with the current state of a resource. One example is a resource that was modified concurrently. Another is a value that must be unique but is already in use. Handling it takes two steps in order: resolve the conflict, then retry the request against the Claude API.